**`raw.githubusercontent.com` in Claude Code cloud sessions**

`raw.githubusercontent.com` is the domain through which committed files from public repositories arrive in Anthropic-hosted Claude Code cloud sessions. The security proxy, which outbound internet traffic from the session's virtual machine passes through, handles this domain in place of the GitHub proxy that carries GitHub operations. The domain is on the default allowlist, so those files stay reachable as long as the environment's network access allows that list.